**Worked example: two revenue figures, one board deck**

Claude Academy's Q3 board-deck use case for Claude Cowork, rated at about 15 minutes, shows Claude finding something that no single source reveals and building the presentation around it. The revenue number is the clearest case.

**The conflict.** The finance team's Q3 report on Google Drive showed $4.2M in revenue. The prompt also named two dashboards, so Claude used Claude in Chrome to open them in new browser tabs and read the live values. Looker showed $4.6M. Delighted showed an NPS of 47, down from 52 the quarter before.

**The resolution.** Messages in `#partnerships` had led Claude to the Apex term sheet and its close date of September 28. The gap between the two revenue figures was Apex revenue that closed after the finance report was finalized. Claude used $4.6M and noted the discrepancy in the data appendix.

**The output.** Claude saved three local files. The PowerPoint deck (`q3-board-deck.pptx`) carried the narrative, speaker notes and anticipated board questions. The Excel appendix (`q3-data-appendix.xlsx`) held the supporting data, with revenue reconciliation among its six tabs. The Word document (`q3-executive-brief.docx`) was a two-page executive pre-read.

**Your part.** Claude chose a figure, and you should verify that choice before the deck leaves your desk:

1. Open the revenue reconciliation tab in the appendix.
2. Confirm that the chosen figure matches the system you treat as the source of truth.
3. Spot-check the slide that cites the figure.